Whether a 300K-token prompt fits depends on which current Claude model receives it. Seventeen of the 18 current Claude API models have room, because their context window holds 1M tokens; three of those 17, Claude Mythos 5.2, 5.1 and 5, require a verified organization. The eighteenth model has a window one fifth that size, 200K tokens, and cannot take any prompt longer than that. It is Claude Haiku 4.5, called with the alias `claude-haiku-4-5`.